**Before writing a fourth batch of instructions**

Picture a developer who has edited the prompt for one feature of a Claude-powered app in three consecutive eval rounds, with that feature's score flat each time. The tempting next step is more text. The correct next step is to investigate whether the grader is at fault, whether the eval harness is at fault, or whether the failure is structural. Piling on material without having asked is the hill-climbing error named grinding content at a wall.